**What do I need installed to use Anthropic's official Python library, and which HTTP client does it sit on?**

Anthropic's official Python SDK for the Claude API lives in the GitHub repository anthropics/anthropic-sdk-python and is published on PyPI under the name `anthropic`, so it installs with:

```sh
pip install anthropic
```

The code in that repository is the v1 line of the SDK. It is built on the `httpx2` HTTP library and needs Python 3.10 or later. That minimum version is declared in the `requires-python` field of the repository's `pyproject.toml`, which is the place to check it.